`org:admin` is a scope that a Workload Identity Federation rule can have, but such a rule can't be managed through the Claude API. Through the API, a rule's `oauth_scope` is limited to `workspace:developer` or `workspace:inference`, as in this line from an `anthropic_federation_rule` in Anthropic's Terraform provider:

```hcl
oauth_scope = "workspace:developer"
```

Rules carrying `org:admin`, or any scope other than those two, are managed in the Claude Console.